**Meridian Connector for Xero: Delegation and Review**

Meridian Connector for Xero is a listing in the Claude plugin marketplace, found under claude.com/marketplace/plugins. Its purpose is delegation: an accounting team working in Claude or Cowork hands client accounting and production work to Meridian Starter. The listing's summary line reads, "Delegate client accounting work to Meridian Starter from Claude or Cowork."

Two ideas organize the way the listing describes the connector. The first is the reusable checklist, which is a firm's own procedure turned into steps that can be run again. An agent carries out those steps in the client's books. The second is client-specific context, meaning the information and instructions that belong to one client and stay with that client's work.

According to the listing, the connector operates across the Xero clients that a firm has authorized, applying checklists and client context together. The record of a run is kept afterward: progress and client-specific instructions remain available, so the team can review them and reuse them on the next run.

This arrangement divides the labor between agent and staff. The agent performs the checklist steps. The listing says the accounting team can then focus on three activities: reviewing the work, resolving exceptions and advising clients. It presents the result as a way to free up the accounting team's time.